**What a passing Auto mode gateway test looks like**

To confirm that an LLM gateway lets the provider review Claude's Auto mode actions in Claude Desktop, an administrator runs a test session and reads the `cli_api_auto_mode_server_check` lines in the diagnostic report. One good result doesn't finish the job. Any `no_verdict` entry in the same results has to be dealt with before moving on, and the test then gets repeated for every model available to users. The entry that shows the review making it through the gateway is the `verdict` line.